**Q: What's the shortest prompt that Claude Sonnet 5.6 will cache? We run a mix of older Claude models and I want to know how they compare.**

The minimum cacheable prompt on Claude Sonnet 5.6 is 512 tokens. That minimum is the length a prompt must reach before prompt caching on the Claude API can apply to it. Here's how it compares with several older models:

| Model | Minimum cacheable prompt |
| --- | --- |
| Claude Sonnet 5.6 | 512 tokens |
| Claude Sonnet 5, Sonnet 4.6, Sonnet 4.5, Sonnet 4 | 1,024 tokens |
| Claude Haiku 4.5 | 4,096 tokens |

When you move a workload from any of those older models to Claude Sonnet 5.6, look again at prompts that you left uncached for being too short. Those with at least 512 tokens can be cached.